**With `fallbacks` on, does the response wipe out everything the first model produced before it refused?**

No. When a Claude API request combines server-side fallback with Resumable Messages (beta, header `resumption-2026-10-08`), the refusing model's complete blocks stay in `content`. What disappears is the incomplete block, the one that was still being written at the refusal. If your app already showed part of it, clear it from the display. Fallback is also possible when the refusal happens inside a tool call, so your code shouldn't treat that case as final. On later requests, send each complete block back as you received it and keep the beta header.